A regional dental-supply wholesaler has a new hire whose first ticket reads: "Write a tool that registers our vendor logins for Claude." Before writing code, she wants to know whether her company can do this at all and which key to use.

The feature is the Claude Tag API, which manages the credentials stored in a Bundle. It is in beta and open to Claude Enterprise organizations only, so her first check is whether the wholesaler is one. If it is, every call to the credential endpoints under `https://api.anthropic.com/v1/organizations/claude_tag/bundles/{bundle_id}` carries an Enterprise Admin API key along with the Claude Tag API headers. The beta header value for the feature is `experimental-claude-tag-2026-10-21`. An organization that is not on Claude Enterprise has no access to this API.